**Decision guide: which module of "Claude with Amazon Bedrock" matches your question?**

The Claude Academy course "Claude with Amazon Bedrock" starts with an introduction that gives an overview of Claude models and ends with a final assessment. Between them sit Working with the API, Prompt evaluations, Prompt engineering, Tool use, Retrieval Augmented Generation (RAG), Features of Claude, Model Context Protocol (MCP) and Agents. This guide separates three consecutive modules: RAG, Features of Claude and MCP.

**Choose Retrieval Augmented Generation when the question is about search and retrieval.** This module teaches text chunking strategies and text embeddings, then presents the full RAG flow and a lesson on implementing it. BM25 lexical search, a multi-search RAG pipeline, reranking results and contextual retrieval make up its second half.

**Choose Features of Claude when the question names a specific capability.** Extended thinking, image support, PDF support and citations each have a lesson here. Prompt caching has two, one on the feature and another on its rules.

**Choose Model Context Protocol when the question is about MCP clients, tools, resources or prompts.** After MCP clients and project setup, the lessons move to defining tools with MCP, the server inspector and implementing a client. Later lessons cover defining resources, accessing resources, defining prompts and using prompts in the client.

Some topics sound as if they could belong to two modules. PDF support and citations are lessons in Features of Claude rather than in the RAG module. "Defining prompts" is an MCP lesson, although the course also has a Prompt engineering module, and "Defining tools with MCP" belongs to the MCP module rather than to Tool use.